**Q: Outline for a Claude API latency optimization report? Headings only, plus anything non-obvious.**

Use these sections, in this order:

1. **Today's speed**
2. **Results**
3. **What was assumed**
4. **Where the time goes**
5. **What was tried**
6. **What's left, and the next step**

The order is the part to keep; the rest of the format is flexible. Results come second, ahead of the assumptions and the analysis of where time is spent, so don't save them for the end. "What was tried" covers the options looked at and what happened with each, which includes the ones that didn't help or that ended in "can't tell" because the difference was inside the noise. The last section pairs what remains with the next step.